**Field reference: retired keys and buckets in EFS data controls, by SDK language**

Enterprise Frontier Safeguards (EFS), in beta on Google Cloud's Agent Platform, uses Cloud Storage buckets and optional Cloud KMS keys that are set per project through the data controls API (beta, called on the Claude API). Retrieving a project's data controls returns three fields that describe keys and buckets on their way out. Their spelling depends on the SDK.

| Meaning | Base name | Java, PHP | C#, Go |
|---|---|---|---|
| Keys EFS no longer uses for new data | `retired_keys` | `retiredKeys` | `RetiredKeys` |
| Buckets EFS no longer uses for new data | `retired_buckets` | `retiredBuckets` | `RetiredBuckets` |
| Time until which the item must be kept | `expires_at` | `expiresAt` | `ExpiresAt` |

**Reading the two lists.** An old key enters `retired_keys` only after EFS has stopped using it for new data, and the same rule governs an old bucket and `retired_buckets`. Right after a setting changes, the item may therefore be missing from its list. That absence gives no permission to delete anything.

**Reading the time.** Each retired key or bucket is listed with an `expires_at` time. A PHP script would read it as `expiresAt` and a C# service as `ExpiresAt`. The key or bucket has to be kept until that time.

**What "kept" means.** Replacing, removing or turning off a key or bucket setting does not end Anthropic's need for the old resource, because data stored earlier still depends on it. The key or bucket must go on working in Google Cloud, and the access originally granted on it must remain in place. A bucket that still exists but has lost that access does not meet the requirement.